Compared with Claude Sonnet 5, Claude Sonnet 5.6 keeps the 1M-token context window, the 128K max output and the base price of $2 input and $10 output per million tokens. Four values change. Adaptive thinking, where the model decides how much to think, becomes always on. Default `effort` moves from `high` to `medium`. The knowledge cutoff advances from January 2026 to October 2026, and prompt cache reads drop from 10% to 5% of the base input price.